**Which key for Claude Code Analytics?**

*What credential does the Claude Code Analytics API take, and who makes it?*

It takes a Console Admin API key. You can recognize one by its prefix, `sk-ant-admin01-...`. An organization admin creates it in the Claude Console, on the Admin keys page at platform.claude.com/keys/admin-keys, so if you don't hold that role, ask someone who does.

Don't mix it up with the Analytics API key, despite the similar-sounding name. That other key is created in claude.ai by a Claude Enterprise primary owner, and it's the credential for the Claude Enterprise Analytics API. For the daily per-user Claude Code metrics of a Claude Platform organization, the Console Admin API key is the one you need.